**Does the folder need tidying before Claude sees it?**

An in-house paralegal named Tomás has inherited more than a hundred audit files from a departed colleague. He assumes that he must sort them into rough piles and fix the worst filenames before any tool can help, and he has started a list to track his progress.

He can drop that step. In the Claude desktop app, Claude can process an entire folder of audit documents at once, including policies, procedures, contracts, evidence and scans. It reads each file to understand what the file is, so no renaming or sorting is needed beforehand.

Tomás starts a Claude Cowork task, gives Claude access to the folder exactly as he found it, and names the audit framework and scope in his prompt. A file called "scan0042.pdf" gets identified from its content.